To have an MCP server POST events to a callback URL, a client configures that URL once for the whole client, and the setting may be omitted. Each subscription gets its own `whsec_` secret from the SDK, and a caller who wants to provide secrets passes `secret_provider=...` instead. In the non-normative Python example of SEP-3415, the MCP Events Extension created 2026-10-05, the object for this is `WebhookConfig`.

```python
client = MCPClient(server_url="...",
                   webhook=WebhookConfig(url="https://proxy.example.com/hooks/client123"))
```